Two panes sit side by side in a spreadsheet-formula explainer: one for Claude's reasoning, one for its answer. The developer needs to sort each small arriving piece into the correct pane. In the Anthropic Python SDK, incremental content from a streamed Claude API response comes in events with `event.type == "content_block_delta"`. A delta is one increment, and its type decides which field holds the content. For `"thinking_delta"`, read `event.delta.thinking`; for `"text_delta"`, read `event.delta.text`.

```python
with client.messages.stream(
    model="claude-opus-5-6",
    max_tokens=64000,
    thinking={"type": "adaptive", "display": "summarized"},
    messages=[{"role": "user", "content": "Explain this nested IF formula"}]
) as stream:
    for event in stream:
        if event.type == "content_block_delta":
            if event.delta.type == "thinking_delta":
                print(event.delta.thinking, end="", flush=True)
            elif event.delta.type == "text_delta":
                print(event.delta.text, end="", flush=True)
```

On Claude Opus 5.6, thinking text is empty unless `display` is `"summarized"`, as set here.